**Design note: what a custom compaction prompt gives up**

This note concerns the `instructions` parameter of the `compact_20260112` edit, part of beta threshold compaction in the Claude Messages API. Threshold compaction has Claude summarize older context once input tokens reach a threshold, and the conversation then continues from that summary. The parameter is one of four on the edit, beside the required `type`, the `trigger` object and the `pause_after_compaction` boolean (default `false`). Its own default, `null`, selects the model's built-in prompt.

Because a custom prompt displaces the built-in one, two behaviors need attention before adopting it.

*Handling of protected values.* Claude Opus 5.6 and Claude Sonnet 5.6 have defaults containing three directions. Values that the system prompt or system messages mark as not to be revealed are left out. The rule that protects each such value is kept. Content that the user shared may be included. A custom prompt for these models should repeat all three, since nothing carries over from the default.

*Access to earlier thinking.* Under custom `instructions`, nine models work from the visible conversation alone: Claude Haiku 5.5, Claude Sonnet 5.5 and 5.6, Claude Opus 5.5 and 5.6, Claude Mythos 5.1 and 5.2, and Claude Fable 5.1 and 5.2. Facts recorded solely in prior thinking blocks are absent from what they write. When those facts are needed in the summary, the default prompt is the one to use.

One constraint holds under either prompt. A direction to omit confidential values is not a guarantee, and a summary may still contain them. The application's interface should therefore never render the contents of a `compaction` block to end users.